A team building a research assistant for travel agents runs long tool-using conversations through the tool runner, the SDK helper that drives a conversation in which Claude calls tools. Their integration relied on the SDK itself to shorten the history: when the conversation grew large, the client sent an extra request asking for a summary. They are now moving from Claude API version `2023-06-01` to `2026-10-21`.

That client-side compaction is removed from the tool runner in the TypeScript and Ruby SDKs. Its successor is server-side compaction, which summarizes the conversation inside the API, so the client makes no separate summarizing request. The team turns it on by passing the beta `compact-2026-01-12` in `betas` and adding a `compact_20260112` edit to `context_management` in the tool runner's parameters. The edit's trigger sets the input-token count at which compaction happens.